If your own model gateway handles the model calls of a self-hosted Claude Managed Agents server (`inference.provider` set to `gateway`), adopting a recently released model repeats a step that you have already done for each model in use. The model's age relative to the server's release doesn't alter the routine. Add the model to the setting named `model_map`, then restart the servers.